"AI Fluency for small businesses" on Claude Academy uses Claude, Anthropic's AI assistant, in its examples. Claude is not mandatory, however: learners are welcome to work with any language model or AI chatbot they prefer. The reason is that the principles and skills explored in the course apply across different AI systems, so the practice is not tied to one assistant.